**Q: How can I tell if a Claude API request actually hit the prompt cache?**

Look at `response.usage`. Next to `input_tokens` and `output_tokens`, it reports `cache_read_input_tokens` and `cache_creation_input_tokens`. In the Anthropic Python SDK:

```python
print(response.usage.input_tokens)
print(response.usage.output_tokens)
print(getattr(response.usage, 'cache_read_input_tokens', '---'))
print(getattr(response.usage, 'cache_creation_input_tokens', '---'))
```

For a concrete reading, take the standard-caching run in the Claude Cookbook's speculative prompt caching example (May 15, 2025). It printed 22 input tokens, 362 output tokens, 0 cache read input tokens and 151629 cache creation input tokens. That request loaded the context into the cache and read nothing from it. For a streamed request, the example obtains `response` with `await stream.get_final_message()`.